An ID that looks like `vlt_01ABC...` in Claude Managed Agents (beta) identifies a vault, the place where MCP server credentials are kept. A PHP application obtains one as `$vault->id` after creating the vault, and can tie it to a person in its own user table by putting that person's ID in `metadata`. The Anthropic PHP SDK call that produces it is `$client->beta->vaults->create`:

```php
$vault = $client->beta->vaults->create(
    displayName: 'Alice',
    metadata: ['external_user_id' => 'usr_abc123'],
);
```